**Q: If all I have is a street address, can TreppMCP find the building? And can it filter a whole set of properties or loans?**

It can do both. The data layer of TreppMCP, Trepp's connector on the Claude marketplace, lets you resolve a property by its address. It also lets you screen populations, meaning larger sets of records, by five criteria: geography, property type, performance, vintage or deal structure. The coverage behind those lookups spans commercial properties, loans, CMBS (commercial mortgage-backed securities) deals and bonds, and Trepp describes that coverage as authoritative.